**Questions and answers: scope and permissions of the athenahealth (beta) connector**

*What is the athenaPatient MCP connector?*
It is the connector behind the athenahealth (beta) listing on the Claude marketplace, and it links Claude to a user's athenahealth medical record.

*Which tools come with it?*
There are 13, all sharing the `get_patient_` prefix. In alphabetical order they are:

```
get_patient_allergies_and_intolerances
get_patient_care_plan
get_patient_current_health_conditions
get_patient_current_medications
get_patient_diagnostic_reports
get_patient_encounter_notes
get_patient_encounters
get_patient_goals
get_patient_info
get_patient_lab_results
get_patient_procedures
get_patient_vaccinations
get_patient_vitals_observations
```

*Who chooses what Claude sees?*
The user does. The athenahealth listing puts it this way: "You decide what information Claude can access."

*Can that choice be changed after the record is linked?*
Yes. The permission can be updated at any time, and it can also be revoked at any time.

*Will Claude diagnose a condition from the record?*
No, according to the listing. Although the tools include `get_patient_diagnostic_reports` and `get_patient_current_health_conditions`, the described role is to help a user understand existing records. Diagnosing conditions is excluded, and so is making clinical decisions.

*Where does a user go for medical advice?*
Medical advice stays with the user's care team. The listing says that Claude, when connected through the athenaPatient MCP connector, always points the user back to that team for such advice.